Before approving a tool for her department, engineering manager Ingrid lists its parts. She is looking at the DataHub Skills plugin in the Claude marketplace and has noted its skills and slash commands. Now she wants to know which specialized helpers it ships for carrying out particular jobs.

The plugin includes four agents:

- `comment-resolution-checker` verifies whether a PR author has genuinely addressed previous review comments.
- `connector-researcher` researches source systems for DataHub connector development.
- `connector-validator` runs provided validation scripts, analyzes their output and reports results.
- `metadata-searcher` executes DataHub search, browse and lineage operations and returns structured results.

Ingrid can see from the list that two agents name connector work directly, one deals with pull request feedback, and one handles catalog queries on behalf of the `datahub-search` and `datahub-lineage` skills.